A car-rental company's booking-change agent is getting its server options from a generator script that zero-pads numbers, expresses time as bare seconds, and strips quotes. The output needs checking before it ships.

Self-hosted Claude Managed Agents is strict about value formats. An integer is plain digits: no sign, no leading zero, no underscore, so `0200`, `+200`, and `2_000` are all wrong. A duration is a number with a unit, such as `30s`, `5m`, or `1h`. Valid entries look like this:

```yaml
server:
  max_connections: 200
  shutdown_delay: 30s
health:
  check_interval: 5m
```

The script must also keep quotes. In the settings file, text that looks like a number or a boolean has to be quoted, as in `"0123"`. Without quotes, the server might not start, or Helm might change the value and report no error.